# Material weakness in Anthropic's audit-support skill

The finance plugin in Anthropic's knowledge-work-plugins GitHub repository contains a skill named audit-support, written to help with SOX 404 compliance. SOX Section 404 requires management to assess how effective its internal controls over financial reporting are. The skill covers the classification of control deficiencies, their remediation, and the testing of common control types. It states that it does not provide audit or legal advice and that qualified financial professionals should review its workpapers and assessments.

The skill defines a material weakness as "a deficiency, or combination of deficiencies, such that there is a reasonable possibility that a material misstatement of the financial statements will not be prevented or detected on a timely basis."

Five circumstances serve as indicators. The first is identified fraud by senior management, whatever its magnitude. The second is a restatement of previously issued financial statements to correct a material error. The third arises when the auditor finds a material misstatement that the company's controls would not have detected. The fourth is ineffective oversight of financial reporting by the audit committee. The fifth is a deficiency in a pervasive control, either entity-level or an IT general control, that affects multiple processes.

The definition covers combinations, and the skill observes that deficiencies which are not significant alone may be significant together. Its aggregation procedure begins by identifying every deficiency in the same process or affecting the same assertion. The evaluator then asks whether the combined effect could result in a material misstatement, considers whether deficiencies in compensating controls exacerbate other deficiencies, and documents the analysis and its conclusion.